# Reference card: two cases where Claude Code hands over a file path

Claude Code can sit on either side of an MCP connection, and on each side some output ends up in a file. The two cases have different triggers and different readers.

## Claude Code as the server

- **Setup:** an application connects to `claude mcp serve` and calls the Bash or PowerShell tool.
- **Trigger:** the command was left running in the background, either because the client set `run_in_background: true` or because a foreground command reached its timeout and moved to the background.
- **Where the path appears:** in the `backgroundOutputPath` field of the result's JSON text, on Claude Code v2.1.295 or later.
- **Who reads it:** the MCP client. It can open the file itself or give the path to the server's `Read` tool as `file_path`.
- **Caveat:** `Read` called with `file_path` alone returns only the first page, and it fails when the file is over the size limit. Adding `offset` and `limit` works at any size.

## Claude Code as the client

- **Setup:** Claude calls a tool on a connected MCP server.
- **Trigger:** a successful result containing no image content exceeds the MCP output token limit.
- **Where the path appears:** in a message that replaces the result in the conversation. The file sits in the session's `tool-results` directory under `~/.claude/projects/`.
- **Who reads it:** Claude, when it needs the content.

The first file holds the output so far of a command that may still be running. The second holds a result that the tool has already returned.